Halfway through the afternoon, Lena copied a reply-saving script and its settings onto a test machine that had been serving Claude sessions since morning. New sessions finish normally, yet no reply files appear, and the paths all look right.

The cause is timing. The runner for a Claude Code self-hosted environment (public beta on Team and Enterprise plans) snapshots `~/.claude/` once, at startup. The capture Stop hook, which writes each turn's final reply to disk, lives in that directory, so a hook added to a running runner takes effect only after a restart.

Lena restarts the runner to pick up her files. In her CI job she orders the steps so that `~/.claude/settings.json` and `~/.claude/hooks/e2e-stop-hook-capture.sh` are in place before the runner starts.